Extra usage is an option on Claude Team and Enterprise plans that admins can enable for individual users, billed at standard API rates. According to Anthropic's August 20, 2025 announcement, Claude seats include enough usage for a typical workday, and extra usage is for times when teams need more. Admins control the maximum amount each user can spend on it, which Anthropic says gives users flexibility and gives admins predictable billing.